Mireille keeps bees and wants a generative artwork connected to her trade, though not a picture of a hive. She wonders how her subject could be present without being drawn. Anthropic's algorithmic-art skill, from the anthropics/skills repository, has a step for this called "deducing the conceptual seed."

Before implementing the algorithm, Claude is told to identify the subtle conceptual thread in the original request. That concept becomes a "subtle, niche reference embedded within the algorithm itself," not always literal. It is woven invisibly into parameters, behaviors and emergence patterns.

The skill gives two ingredients different jobs. The algorithmic philosophy, the manifesto Claude writes first, "provides the computational language." The deduced concept "provides the soul." The skill marks the step as critical and places it after the philosophy is written and ahead of the p5.js implementation.